Picture an agent on the Claude API that makes three tool calls. Claude might think before the first call, skip thinking after the first result, and think again after the second. Another run might contain no thinking anywhere. All of these are normal, because Claude determines whether to think separately for every request and nothing about that decision is locked in at the start of the loop. This reset is how adaptive thinking behaves with tools.